# Troubleshooting `claude plugin eval` cases

These entries cover common surprises when testing a Claude Code plugin with `claude plugin eval` (Claude Code v2.1.269 or later). A grader is a pass/fail check on what Claude produced.

**The plugin isn't found.** A case tests the nearest enclosing plugin unless its `plugins` field says otherwise. When auto-detection misses yours, name the plugin directory, with the path relative to the case directory:

```yaml
plugins: ["../.."]
```

**The run fails after you add an `env` entry.** Keys in `env` must match `EVAL_[A-Z0-9_]*`, and any other key fails the run. Rename `BUILD_MODE` to `EVAL_BUILD_MODE`.

**A variable exported in your shell never arrives.** Runs inherit only an allowlist: basics such as `PATH` and locale, proxy and certificate settings, the variables that select and authenticate your model provider, most `ANTHROPIC_*` and `CLAUDE_CODE_*` configuration, and `EVAL_*`. Export a toolchain setting or anything else under an `EVAL_*` name.

**Fixture files are missing.** The Bash script named in `context.scaffold_script`, a field that only `case.yaml` has, is skipped unless you pass `--scaffold`. When it does run, it gets a minimal environment and 120 seconds, and a non-zero exit fails the run.

**Scores are low and runs show errors.** Check the turn cap. `max_turns` is `10` by default, and hitting it counts as a run error that usually lowers the score. Raise it generously, up to 200. The separate `timeout_seconds` cap is `300` per run and can go to 3600.

**A regex over `trace` misses text you know is there.** The `trace` target is the session as JSON, one message per line, with quotes and newlines escaped, so the pattern has to match `\"` instead of `"`. An `llm` judge has a different blind spot: it sees only the first 12 and last 12 messages, while a `regex` grader sees all of them.